**Graphify plugin for Claude: no API key needed, right?**

Right. The Graphify plugin connects to Claude through OAuth, so you authorize the link to your account and there is no API key to create or paste. Three other things do have to be in place before it is useful: a Graphify account, access to a workspace that has been indexed, and a repository in it that is ready to query. Graphify's repository memory, which saves and recalls notes about a repository, carries one more condition, because those memory features depend on your workspace plan.